**Q: My app asks Claude a dozen questions about the same report, each in a separate API call. Do I really have to send the whole document every time?**

No. The Claude Files API lets you upload the file once and get back an identifier. Later Messages API requests point to that upload by putting its `file_id` in a content block, which is one item in a message's `content` array. In the TypeScript SDK, where `uploaded` is the object returned by `client.files.upload`, the block looks like this:

```typescript
{ type: "document", source: { type: "file", file_id: uploaded.id } }
```

All twelve calls can reuse the same ID, so the report is never re-uploaded. The file content used in those messages is still billed as input tokens.